# What the fallback model does and doesn't let you change

A fallback credit retry on Claude Platform (beta) sends a refused request to a different model and presents the refusal's token so that the conversation isn't cached at full cost twice. The `model` field can change. The new model's differences, however, justify only certain edits.

The choice of model is itself limited. Each refusal has permitted fallback models, and a retry aimed at any other model is reported as `invalid_target_model`. Nothing in the body needs repair in that case. The application switches to a permitted model while the token's 5 minutes last.

Betas do not follow the model. Whatever list went with the refused request goes with the retry, even if the developer believes that the fallback model needs one more or one fewer. The `server-side-fallback` and `fallback-credit` betas are among the exemptions: the two requests may use different ones, though the retry can't go without. For `context-1m-2025-08-07`, the answer is to omit it from both requests on models whose context window is 1M tokens, since it has no effect there.

Two reasons in `usage.fallback_credit` concern the content of the retry. `body_mismatch` says that a field, a message or a beta no longer equals the refused request's. Putting the original back resolves it, as does dropping an assistant message that the retry added. `variant_fields_present` says that the fallback model doesn't accept some of the settings, and `remove_to_redeem` lists the fields to delete. Suppose a developer edits the `system` prompt to suit the new model: that is a mismatch to undo. A field that the API itself names in `remove_to_redeem` is one to take out. Either correction counts only within 5 minutes of the refusal.